Which workspace do you work on after a create call finishes only partway? With the Admin API and Enterprise Frontier Safeguards (beta), the `workspace_created_incomplete` response has a message to follow, and usually it asks for an update to the workspace that now exists. Check first whether your organization has Legacy Zero Data Retention (ZDR), because in that case an instruction to update is handled by archiving the workspace and creating another. The ID of the workspace in question is in `error.details.workspace_id`.